**Q: In my Agent SDK app, I registered a callback hook on `PreToolUse`. If the callback hangs past its timeout, the tool just goes ahead, right?**

The opposite happens. An Agent SDK callback hook on `PreToolUse` that exceeds its timeout blocks the tool call.

`PreToolUse` is the Claude Code hook event that runs after Claude creates a tool's parameters and before the call is processed, and a hook on it can allow, deny, ask, or defer the call. A callback that runs past its timeout stops the tool call even if it would eventually have allowed it, so keep the callback's work within its timeout. If tool calls are being blocked unexpectedly in an Agent SDK app, check whether the `PreToolUse` callback is timing out.